A freelance web developer tidied her disk and moved a client project to another drive. Her coding conversation for that project was then stuck, because its working folder no longer existed. The same afternoon, a session link from a second client opened a "session not found" page.

The Code tab of Claude Desktop gained a remedy for each problem in v1.18286.0 (2026-07-02). For the missing folder there was a "Choose folder" option. She picked the project's new location, the conversation forked into that folder, and the stuck session was archived. Work continued in the fork, not in the original session.

For the link, the "session not found" page had a "Switch organization" option. She belonged to more than one organization and had the wrong one active, so she switched and reopened the session link under the right one.